A strategy analyst at a logistics firm has to brief her board on how AI coding tools might change the business beyond the engineering floor, and she wants a short outline to build on. Anthropic's 2026 Agentic Coding Trends Report offers one under the heading "Impact trends: What agents may change in 2026." That part of the report covers three trends. Trend 6 is that productivity gains reshape software development economics. Trend 7 is that non-technical use cases expand across organizations. Trend 8 is that agentic coding improves security defenses but also offensive uses. Each trend comes with three predictions. The analyst can organize her briefing around cost and timelines, then departments outside engineering, then security, and she should present all three as Anthropic's forecasts for 2026.